**Q: Which Claude model first for a customer support agent? Some of our conversations run long and involve many steps.**

Start with Claude Opus 5.6. Picking a model for support means trading off three things: cost, accuracy and response time. Claude Opus 5.6 is the recommended starting point for a balance of all three.

Your long conversations fit it well. Claude Opus 5.6 suits even the most complex support scenarios, the ones that demand deep reasoning across long, multistep exchanges. If replies later need to be quicker, lower the effort level, and try Claude Haiku 5.5 if retrieval-augmented generation (RAG), tool use or long prompts still leave them too slow.